`determination` appears at two levels in a response sent through Anthropic's Safety Cases API (beta). At the top level it is required and judges the Safety Case as a whole. Inside the optional `verdicts` list it judges a single flagged message. Every verdict also has an `item_id` and a `policy_category`, which is singular and holds one category or `null`. A verdict of `no_violation` always pairs with `null`.

```json
{
  "determination": "violation",
  "policy_categories": ["cyber"],
  "verdicts": [
    {
      "item_id": "msg_01XFDUDYJgAACzvnptvVoYEL",
      "determination": "violation",
      "policy_category": "cyber"
    }
  ]
}
```